**Q: My understanding is that code in Anthropic's Rust SDK isn't supposed to error out when it meets an enum value it has never seen. Have I got that right?**

Yes. The review instructions in REVIEW.md of the anthropic-sdk-rust repository mark as Important, alongside functional bugs, any code that fails on an enum member, union variant or field that this version of the SDK does not know.

Two other Important findings concern the request side. One is a client-side copy of validation that the API does. The other is code that validates, reorders, defaults or drops part of a request the caller built. A pull request that does any of those four things to the caller's request gets reported.